Questions in a retirement savings app range from "What's 200 plus 50?" to a 30-year projection with monthly compounding, accurate to the cent. The developer is considering two endpoints, one with a calculator and one without, and a router to choose between them.

Including the code execution tool in each Messages API request lets Claude make that choice. With the tool available, a supported model such as `claude-opus-5-6` runs code for non-trivial math: large numbers, many steps, or results where precision matters. The projection fits that description. Simple arithmetic, well-known math facts and simple unit conversions get a direct answer with no code, so the addition, or "How many months are in five years?", comes back as plain text.

The entry for `client.messages.create(...)` in the Python SDK:

```python
tools=[{"type": "code_execution_20250825", "name": "code_execution"}]
```

For a borderline question, the prompt can ask explicitly, as in "run code to verify this."